**Computer use tool and browser use tool**

The computer use tool and the browser use tool differ in what they operate. The computer use tool controls desktop computer environments with the Claude Messages API. The browser use tool lets Claude navigate webpages, read them, and interact with them, and the browser it works in is one that the developer runs.